**Matching a document job to Claude's PDF support on Amazon Bedrock**

One developer wants the key points pulled out of a file and condensed, while another wants answers to specific questions about what a file says. A third needs its structure and formatting analyzed. The files may run to multiple pages or combine text with images. For PDFs sent through Amazon Bedrock, every one of these jobs falls under Claude's PDF support, which also processes multi-page documents efficiently.